A C# tabletop adventure generator offers "wild" and "tame" story modes. The modes differ only in the randomness settings sent with each chat call, and since the last package upgrade, switching between them seems to change nothing.

The app reaches the Claude API through an `IChatClient` adapter created with `AsIChatClient()`. In v13 of the Anthropic C# SDK (the `Anthropic` package, the first version to use API version `2026-10-21`), these adapters ignore three sampling options:

- `ChatOptions.Temperature`
- `ChatOptions.TopK`
- `ChatOptions.TopP`

Whatever values the two modes assign to those properties have no effect through the adapter, so adjusting the numbers will not bring the difference back. The developer should search the project for the three property names, remove the assignments, and stop presenting modes that depend on them alone.